Fiona manages workforce tools at an airline's baggage desk. She wants to see the set of statuses defined in Zoom Contact Center, add a new one and retire one nobody uses. Scanning the permission names for the word "status" turns up nothing that fits.

System statuses are filed under preferences. The Zoom plugin's classic OAuth scopes reference in anthropics/knowledge-work-plugins lists two such scopes, a scope being a named permission with associated APIs. `contact_center_preference:read:admin`, described as "View your contact center preference information", covers List system statuses and Get a system status. `contact_center_preference:write:admin`, described as "Manage your contact center preference information", covers Create a system status, Update a system status and Delete a system status. Fiona's app uses the read scope to show what exists and the write scope to add and remove statuses.